**Decision guide: does IDC Quanta fit the job?**

IDC Quanta is a connector between Claude and IDC's research library. Four questions show whether it suits a given piece of work.

**Is the topic one that the connector addresses?** The marketplace listing names four subjects: market sizing, vendor evaluation, competitive positioning and forecasts. A question about how large a market is, or about how vendors compare, falls within that range. The question is put to Claude in plain language.

**What form should the result take?** IDC Quanta can return a sourced answer, a vendor scorecard or a competitive brief. Someone weighing suppliers might ask for the scorecard, while someone who needs a single number might want only the sourced answer.

**Must the numbers be traceable?** According to the listing, every figure is linked to the original IDC document. The stated aim is that the analyst behind the number is never lost, so the work can point back to where each figure came from.

**Is the needed content within the user's entitlement?** The connector only retrieves IDC content that the user is entitled to. Material outside that entitlement is not something IDC Quanta retrieves.

One further limit settles some cases immediately. IDC Quanta does not create, edit or delete anything in a user's account. A task that depends on changing something in the account cannot be done through this connector, whereas a task that depends on fetching entitled IDC research and citing it matches what the connector is described as doing.